So that a plant can catch a typo, Claude for Manufacturing shows a commercial rate back exactly once, in the approval draft at onboarding step 10, and from then on confirms it by name rather than by value. The figure may still appear in internal work such as priced downtime, internal margin lines and cost-basis sheets. It never belongs in logs, sample data, the gaps list, the config profile page, the readable setup summary or anything customer-facing. The plugin's config profile names these two rules Echo and Audience.